**Pausing…** and **Paused** are the labels that the console of a self-hosted Claude Managed Agents server puts on an agent during a pause. The agent's sessions don't have to match: the console can show them as **Idle** while the agent carries either label. An **Idle** session is therefore no sign that the pause failed. The agent's `status.type`, which goes from `pausing` to `paused`, gives the state through the API.